Kenji, a computer science student, is building a study-group app as coursework. He has his Zoom app credentials in environment variables and needs to know where to send users to approve access, and what to put in the address.

The OAuth state example in the Zoom plugin, a partner-built Claude plugin in anthropics/knowledge-work-plugins, builds the authorization URL from `https://zoom.us/oauth/authorize`. It sets four query parameters and then redirects the user:

```javascript
const authURL = new URL('https://zoom.us/oauth/authorize');
authURL.searchParams.set('response_type', 'code');
authURL.searchParams.set('client_id', process.env.ZOOM_CLIENT_ID);
authURL.searchParams.set('redirect_uri', process.env.ZOOM_REDIRECT_URL);
authURL.searchParams.set('state', state);

res.redirect(authURL.toString());
```

Here `state` is a random value that the route has already generated and saved in the session. Including it lets the app check the callback for Cross-Site Request Forgery (CSRF).